`MessageContentParam` takes over from `MessageParam::Content` in v2 of the Claude API Ruby SDK (API version `2026-10-21`), and two beta constants moved as well. Names that begin with `Beta` live under `Anthropic::Beta`, and the rest under `Anthropic`. The `Role` enum modules stay.

| Removed | Replacement | For a system message |
| --- | --- | --- |
| `MessageParam::Content` | `MessageContentParam` | `SystemMessageParam::Content` |
| `BetaMessageParam::Content` | `BetaMessageContentParam` | `BetaSystemMessageParam::Content` |

`BetaMessageParam::ClearAt` is replaced by `BetaSystemMessageParam::ClearAt`.